**I'm writing a coding agent on the Claude API and was about to design my own shell and file-editing tools. Any reason not to?**

Yes: Anthropic-schema client tools already cover standard dev operations such as bash, file editing, and desktop and browser control, through `bash`, `text_editor`, `computer` and `browser`. Anthropic publishes their schemas, and those schemas are trained-in, so Claude calls them more reliably than a custom tool doing the same job. Execution stays with you, though. As with a tool you define yourself, the response contains a `tool_use` block, your application runs the shell command or edits the file, and you send back a `tool_result`. You skip designing the interface but still supply the code that performs the operation.